**Q: We're in-house. Can't we just set once, during setup, that we're the party receiving IP, so the ip-legal review never has to work it out again?**

The `ip-clause-review` skill in anthropics/claude-for-legal is built on the opposite view. It treats which side the company is on for IP (granting, receiving or both) as a per-document question, "not a one-time setup answer." Its illustration is an in-house counsel who reviews an employment agreement and is on the receiving side, then reviews an out-license the same day and is on the granting side. The posture inverts between the two documents, so the skill has Claude establish the side for each agreement.